`/ship [level] [pr] [+bot]` is a Claude Code skill that takes your work toward a ready pull request. It commits and pushes where it is able to, opens a pull request on GitHub, GitLab, Bitbucket, or Azure DevOps if your branch doesn't have one, and then reviews the change. After that, Claude watches the pull request in the current session and pushes fixes for review feedback and failing checks. To end the watch:

```text
/ship stop
```